To narrow a connected MCP (Model Context Protocol) server down to a handful of tools in Claude Managed Agents, disable everything and then enable tools one by one. Identify each tool by its bare name, exactly as the server reports it. Besides `name`, a per-tool entry may carry `enabled` and `permission_policy`, but neither a `type` field nor the web settings that `web_search` and `web_fetch` take in the agent toolset. On the `mcp_toolset`, the two halves are written `default_config: {enabled: false}` and `configs: [{name, enabled: true}]`.